Knowing that approval codes are single-use, the author of a museum audio-guide writer disabled all retries. Now any network stall during account connection sends the museum's administrator back to approve from scratch.

That caution is unnecessary. In Linked billing (Claude Platform OAuth, beta), the authorization code works once, yet resending it to `https://auth.claude.com/v1/oauth/token` after a timeout is safe, because both possible outcomes are harmless.

If the first attempt never reached `auth.claude.com`, the code is unused, and a retry succeeds as long as it falls within the code's 5 minutes. If the first attempt got through and only the response was lost, the retry returns `invalid_grant` and changes nothing.

So on a timeout, send the same code once more. Should `invalid_grant` come back, check whether the museum is linked before choosing the next step.